A pull request at a bike-share company changes one setting on the tool that lets its Claude agent mark a docking station as out of service. The process behind that tool has had its dependencies pinned for months, and the reviewer wonders whether the setting can ship by itself.

It should not ship first. In Claude Managed Agents, a custom tool is one the developer adds beyond the built-in toolset, and some SDK process serves it, such as a self-hosted worker using `tool_runner()`. Before `auto` or `always_ask` is set on a custom tool, the SDK that serves that tool has to be upgraded. The rule applies to both values. The reviewer therefore splits the work in two: one change upgrades and deploys the SDK in the process serving the docking-station tool, and a later change sets `auto` or `always_ask` on the tool.